A podcast research tool splits each transcript by speaker turn and sends the pieces to Claude as custom content documents in the Citations feature. The team is now adding a search across the whole back catalog and wonders whether retrieved episodes need a different way of chunking to be quoted precisely.

The thinking carries over. `search_result` content blocks in the Claude Messages API follow the same block-based citation model as custom content documents: you supply a list of text blocks, and a citation points to a range of them by index. For search results, that range is `start_block_index` (0-based) to `end_block_index` (exclusive) inside a `search_result_location` citation, which also carries the `source` and `title` you provided.

So each retrieved episode becomes one `search_result` block, with one text block per speaker turn in `content` and `"citations": {"enabled": true}`. Whole blocks are the citable unit, so block size sets quote size.